**Q: How current is Anthropic's guidance on using Claude for legal work, and can I rely on it as a legal opinion?**

The guidance describes Anthropic's products and Anthropic's perspective on publicly available legal authorities as of June 2026. It is not legal advice, so it can't stand in for an opinion from counsel. The date matters because Anthropic describes this area of law as moving quickly. The court decisions it covers, including *United States v. Heppner*, *Warner v. Gilbarco* and *Morgan v. V2X*, are not appellate decisions, and courts in other jurisdictions may see the issues differently. Treat it as the vendor's view at that date, and take the question of whether your Claude configuration meets your confidentiality, privilege or regulatory obligations to your own counsel.